**Which tools in the Litera connector for Claude deal with uploading and comparing documents? Exact names, please.**

Three of the Litera connector's tools relate to that workflow. One is the upload tool, and two carry the `compare__` prefix:

```
litera__upload_document
compare__compare_documents
compare__perform_redline_summarization
```

Each name uses a double underscore between the prefix and the rest. From the user's side, the workflow is to upload two or more versions of a document and ask Claude to compare them, which returns a redline, a marked-up view of the changes, and a link to the Litera viewer. Comparisons require a Practice of Law Pro or Advanced license.